**Q: Weekly job with the Claude Agent SDK: list which of last week's TODO items are still open. Do I need to resume the old session for that?**

You don't. This job needs only what the last run reported, so start a fresh session each cycle and feed the prior findings in. The finding ids in last week's reply carry everything the comparison requires. You also get two benefits from skipping resume: each cycle judges the code fresh, and there is no saved session that can go stale or missing between cycles. Resuming is for jobs that depend on everything the previous pass read, including material that never made it into the reply.